A head of legal delegates a contract check and wants to know what document will come back.

With the dpa-review skill in the privacy-legal plugin of Anthropic's claude-for-legal repository, the output is a review memo on the Data Processing Agreement (DPA). It opens with the work-product header from the `## Outputs` section of `~/.claude/plugins/config/claude-for-legal/privacy-legal/CLAUDE.md`, which differs by user role. The memo states the direction (processor or controller), the review date, and whether the DPA is attached to an MSA or standalone. A two-sentence bottom line follows, with issue counts:

```markdown
**Issues:** [N]🟢 [N]🟡 [N]🟠 [N]🔴
```

After that come a term-by-term section, privacy policy consistency, consolidated recommended redlines ready to send back, and an "If they won't move" section.